An engineering manager asks what record remains at Anthropic after her team's sessions fetch packages and open pull requests through the company's own proxy. She assumed that request contents were never part of it.

For sessions in Claude Tag, and for the sessions and Claude Tag routines they start, Anthropic can keep network events for requests through the self-hosted Agent Proxy. It keeps them on a best-effort basis, so she shouldn't treat them as a complete log.

GitHub is where contents appear. In sessions that use Anthropic-managed git, the git access that claude.ai sets up, the proxy relays GitHub traffic to Anthropic. For that relayed traffic, an event includes up to the first 4 KB of the request body and up to the first 4 KB of the response body. The start of a pull request description can therefore be in an event.